**`error.details.error_code` values for Upload File**

`error.details.error_code` is the field of an error response body that identifies the specific failure on the Claude API's Upload File endpoint, `POST /v1/files`. Five values are listed for this endpoint, all with HTTP status 400:

- `claude_code_key_creator_not_member`
- `cmek_key_disabled`
- `cmek_key_network_blocked`
- `organization_on_hold`
- `storage_quota_exceeded`

These five are not the only failures possible, since the endpoint, like any method, can also return the API's general HTTP errors.